While editing a Claude Enterprise custom role, an administrator may see a model that is listed but cannot be switched on. That model is disabled for the organization and must be turned on there first. Likewise, a model can't be chosen as the role's default unless the role grants access to it. Models that are available get an on/off switch, a gear icon beside a model selects its highest allowed effort level, and "Save" applies the changes. All of these controls are on the role's "Models" tab.